**Stopping Claude Code startup events before the first gateway sign-in**

Forcing sign-in to Claude apps gateway through managed settings doesn't silence the Claude Code CLI from its very first start. Usage analytics and error reporting shut off while the CLI is signed in to the gateway, but until the developer has signed in for the first time, startup events still reach Anthropic. An administrator closes this gap by adding one more item to the client-side managed settings that already force the gateway sign-in. That item is `DISABLE_TELEMETRY`.